**I've moved on to more advanced summarization prompts for Claude, so I dropped my examples. Those were just for the beginner version, right?**

Keep them. In the Claude Cookbook guide "Summarization with Claude" (August 7, 2024), multi-shot prompting, meaning a prompt that includes several examples, turned out to be a really good first attempt. The guide recommends incorporating it alongside the advanced summarization techniques to raise performance further, rather than treating it as a stage to leave behind.

The same advice covers how to edit your prompts between rounds. Aim each refinement at a specific issue, such as conciseness or completeness. If your evaluation shows summaries running too long or leaving things out, revise the prompt for that particular problem.